**Who should I use for embeddings with Claude?**

I'm building search over specialized documents and wonder whether Anthropic points to anyone, ideally with models tuned to a particular field.

**Answer:** Voyage AI is the provider that Anthropic recommends for embeddings, according to a reference answer in the evaluation set of the Claude Cookbook's "Retrieval augmented generation" guide (July 2, 2024). The same reference answer says Voyage AI offers customized or fine-tuned models for specific domains and for individual customers.

The guide follows that recommendation itself. Its basic retrieval system pairs an in-memory vector database with Voyage AI embeddings, and the Python setup installs both libraries:

```python
%pip install anthropic
%pip install voyageai
```

Running it requires two API keys, one from Anthropic and one from Voyage AI.